Narrowing a citation to its concrete kind does not require a `switch` statement in the Claude API C# SDK. Each `TextCitation` union also has one accessor per kind. Character, page and content block locations are picked with `TryPickCitationCharLocation`, `TryPickCitationPageLocation` and `TryPickCitationContentBlockLocation`. For the two kinds tied to search, the name gains an `s`: `TryPickCitationsSearchResultLocation` and `TryPickCitationsWebSearchResultLocation`. These five methods stand in for `switch (citation.Value)`.